`partner-built/zoom-plugin/skills/oauth/references/granular-scopes.md` is the granular OAuth scopes reference in the oauth skill of the Zoom plugin for Claude, kept in the GitHub repository anthropics/knowledge-work-plugins. Its Zoom Rooms Content table pairs each Digital Signage library endpoint and each Zoom Rooms background image library endpoint with a granular scope. Every scope in that table begins with `zoom_rooms:` and has four colon-separated parts: the prefix, an action, a resource, and either `admin` or `master`.

```
zoom_rooms:<action>:<resource>:<admin|master>
```